# How to Prepare a Third-Party Deployment for Claude Desktop v1.46388.1

Claude Desktop v1.46388.1 (2026-09-04) carried two breaking changes for third-party (3P) deployments, along with some changed behavior. Administrators moving devices from an earlier version can work through these steps.

1. **Confirm that Claude Code's managed settings parse.** Check the `managed-settings.json` file, any drop-in, the device-management plist, and the Windows policy registry value on managed devices. With this release, Claude Code began refusing to start when one of them could not be parsed, and it named the one at fault. Sessions on that device stay blocked until the file or value is fixed or removed. Earlier versions ran without those settings.

2. **Move the restart deadline in served configuration.** `relaunchEnforcementHours` is the window before a restart prompt becomes a required restart. Its served path changed from `bootstrap.relaunchEnforcementHours` to `lifecycle.relaunchEnforcementHours`. This release stopped reading the old path, and earlier versions do not read the new one. The flat-format and device-management key name did not change.

3. **Decide whether the new default suits you.** The default window went from 1 hour to 24 hours. The key also became settable from device management. If a device-management profile sets any app-behavior key, it takes precedence over a served value for this key, so set `relaunchEnforcementHours` in that profile as well.

4. **Review MCP server filtering.** Claude Code's `allowedMcpServers` setting, which lives in its `managed-settings.json` and not in the managed-configuration schema, was narrowed to servers that users add themselves. A server from a `managed-mcp.json` file that the allowlist had been filtering out loads after the update. List it in `deniedMcpServers` to keep it off.